**`cursor_position` and the shared coordinate frame**

`cursor_position` reports in the same frame that `coordinate`, `start_coordinate` and `region` use throughout `computer_toolset_20260801`, the Claude API computer use toolset. That frame is the pixel space of the full-display screenshots your application returns, with the origin at the top left. A `zoom` call doesn't replace it: positions that Claude gives afterward still refer to the full screenshot and are never relative to the zoomed image. Applications that shrink screenshots before returning them have to scale Claude's coordinates back up before acting on the real display.